**User, system, user: why does the Claude Messages API refuse this order?**

*I assumed a `role: "system"` message was fine anywhere after a user message. My array goes user, system, user, and I get a 400.*

Following a user turn satisfies only half of the rule. A mid-conversation system message that carries content (`text` blocks, or the beta `tool_addition` and `tool_removal` blocks) is checked on both sides. The message before it must be a `user` turn, or an `assistant` turn that ends in a server tool result. After it, either `messages` ends or an `assistant` turn comes immediately. Your array fails the second check, since another user turn follows the system message. Any position outside these conditions returns a 400 error. Moving the system message after the final user turn, so that it closes the array, makes the request valid.